Whether a Python Claude Agent SDK application is set up correctly depends on files such as `requirements.txt` and `pyproject.toml`, on the installed SDK and its version, and on how `.env` and API keys are handled. It also depends on SDK usage patterns, on how the agent is initialized and configured, on error handling and functionality, and on complete documentation. The Agent SDK Development Plugin reviews each of these through its Python verifier agent, `agent-sdk-verifier-py`.